A technical writer is sure her Markdown manual is UTF-8, since every file in the repository is meant to be. Still, when she asks Claude Code to fix a typo on line 5, the result is `File is not valid UTF-8`. After some digging she finds a single cut-off character near the end of the file, nowhere near the typo.

That one spot explains the refusal. Claude Code's check covers the file's bytes as a whole, so even one invalid byte sequence triggers the message in a file that is meant to be UTF-8, wherever the edit lands. The Edit, Write, and NotebookEdit tools write UTF-8, or UTF-16LE behind its byte-order mark, and they never convert a file's encoding on their own. Nothing was written to her manual. Once she fixes the invalid bytes, she can ask Claude to make the edit again.